Weeks after a review, an advisor spots an unfamiliar entry in the analytics platform's library and scrolls back through the chat to see where it came from. The portfolio-rebalance-review skill in Anthropic's Claude for Financial Advisors plugin has Claude report, unprompted, whatever the run created in a connected system. The report comes just before the closing directions and the export question. It names one saved portfolio, and a second only where the advisor asked for the comparison of current against proposed. Each gets one line in the advisor's language rather than the tool's, and each is named so the advisor can find it later, since the plugin has no tool that deletes it. Only writes that happened are covered. It is a report, not a request, and is never softened into asking whether that was alright.